On a quiet afternoon, an engineer at a game studio wants to point the component that manages sandboxes at a new internal address. The studio's level-testing agents have sessions full of generated files, and the plan is to edit one environment variable on the live Kubernetes deployment and move on.

In self-hosted Claude Managed Agents on Kubernetes, that component is the dispatcher, and editing it live risks losing data. If its proxy or its `ANTHROPIC_BASE_URL` changes while it is running, the dispatcher can delete sessions' files. This warning matters in upgrades from 0.16.0 or earlier, where proxy and address changes are often needed.

The engineer should stop the dispatcher first, by following the "Stop running work" procedure through step 3, which halts the dispatcher and its sandboxes. Only then does either setting change.